**`WorkspaceID` in Go, `WorkspaceId` in C#: the capitalization differs**

`WorkspaceID` is the Go name for the workspace ID in the beta client for Claude Models on Google Cloud (Anthropic managed), while C# spells it `WorkspaceId` on `GoogleCloudClientOptions`. Both languages call the project `Project`.

```go
client, err := googlecloud.NewClient(ctx, googlecloud.ClientConfig{
    Project:     "billing-bot",
    WorkspaceID: "wrkspc_...",
})
```

Python and Ruby use `project` and `workspace_id`; TypeScript and PHP use `project` and `workspaceId`. Constructor values beat environment variables.